Grace wants moderators of her Windows webinar tool to click a participant's video to select that person. She adds mouse handling to her main window's code, but clicks on the video never arrive, although clicks elsewhere work.

The cause lies in how Custom UI mode of the Zoom Meeting SDK for Windows is built. In this mode the app supplies the meeting window, and the SDK places a child HWND (window handle) inside it for video. That child has its own WndProc, the procedure that processes window messages, and it intercepts input. The parent window's WndProc never sees mouse or keyboard events that land on the video area.

The SDK forwards those messages back to the app through callbacks. According to the Zoom plugin's Custom UI architecture page, Grace must handle clicks on the video in `onWindowMsgNotification`, not in her parent WndProc.